**Q: If dropped thinking blocks aren't billed, can't I just opt into dropping them on the Claude API and keep editing history for free?**

Unbilled isn't the same as free. Where the preserved-thinking check is enforced, an invalid edit (to `system`, `tools` or earlier messages) gets the request rejected by default. You can opt into dropping the failing thinking blocks instead, through a request field. That field needs a beta header, as does the response's list of dropped blocks. The dropped blocks go unbilled, but the model may think again to rebuild that reasoning, so the session can still cost more. The edit restarts the prompt cache as well. Which models are checked, and what a failed check does, change with releases, so confirm the current behavior before depending on it.